The postmortem-report skill in the "Ship Your First Managed Agent" workshop requires a table of pages, meaning the on-call pages that fired. For each one the table gives the page id, the service and the root cause. The skill also says how to group them: "Pages that share a root cause are one incident; mark the others as symptoms."